**If each of our workspaces gets its own terabyte in Claude's Files API, we're fine. Is that how the quota works?**

No, the 1 TB of total storage is for the organization, and your workspaces don't each get their own allowance. A second limit applies per file: a single upload can be at most 500 MB.

To free space, you can delete files with `DELETE /v1/files/{file_id}` or let them expire. A file uploaded with the `expires_in_seconds` form field gets an `expires_at` timestamp, and once the file passes that time its content is released from your storage quota. The expired file's metadata stays visible for up to 30 days, but the content no longer counts toward the 1 TB.